**Q: Just checking my understanding before I wire this up: in Zoom's Windows Video SDK, I register for events by handing a delegate object to the main SDK interface, and there's no return code to check, right?**

Yes. The callback interface is `IZoomVideoSDKDelegate`, which declares event methods such as `onSessionJoin()` and `onSessionLeave()`. You register a pointer to your delegate on `IZoomVideoSDK`, the main interface, with `addListener`, and you unregister it with `removeListener`. The Zoom plugin's Windows API reference in anthropics/knowledge-work-plugins shows both methods returning `void`:

```cpp
virtual void addListener(IZoomVideoSDKDelegate* listener) = 0;
virtual void removeListener(IZoomVideoSDKDelegate* listener) = 0;
```

That sets them apart from methods such as `initialize` and `leaveSession`, which return a `ZoomVideoSDKErrors` code.